**`client.messages.stream` in a subagent turn (Python SDK)**

`client.messages.stream` carries every subagent turn in Anthropic's orchestration-mode example for the Claude API, in which subtasks run as parallel nested agent loops. The call sets `max_tokens` to 64000 and supplies the subagent's system prompt, the shared effort level, the bash and `report_findings` tool definitions, and a timeout. `get_final_message()` yields the finished response, whose content joins the history as an assistant message.

```python
with client.messages.stream(
    model=model,
    max_tokens=64000,
    system=subagent_system,
    output_config={"effort": EFFORT},
    tools=[BASH_TOOL, REPORT_TOOL],
    messages=messages,
    timeout=REQUEST_TIMEOUT_SECONDS,
) as stream:
    response = stream.get_final_message()
messages.append({"role": "assistant", "content": response.content})
```